**Telling Terraform which organization's Claude Tag settings to manage**

Before Terraform manages Claude's behavior in Slack, Anthropic's provider has to be installed and configured with the ID of your Claude Enterprise organization. No other type of organization can use the beta Claude Tag API that sits behind the `anthropic_beta_claude_tag_*` resources. The ID goes in the provider block, as the value of `organization_id`.